**Must I spend one request closing out the `wait` call and another delivering the async tool's output?**

One request does both. On the Claude API, after a response with tool calls, a late result (the delayed output of a call first answered as `running`) goes in the message that answers those calls. Here `toolu_02` is Claude's call to the wait tool and `toolu_01` is the slow call:

```json
{
  "role": "user",
  "content": [
    { "type": "tool_result", "tool_use_id": "toolu_02", "content": "A result arrived." },
    {
      "type": "tool_result",
      "tool_use_id": "toolu_01",
      "content": "227 passed, 1 failed: test_login"
    }
  ]
}
```

A response containing a server tool call or an MCP connector call that has no result yet is the exception. It follows separate rules for async tools with server tools in the request.